**Recording sources, timing, quality and appeals for a review**

Reconstructing a prior authorization review later means knowing which MCP connectors and data sources were used, when the request arrived, when assessment finished and how long it took. Confidence figures for clinical extraction, the overall assessment and the average criterion evaluation show its quality. Anthropic's Prior Authorization Review skill (anthropics/healthcare repository) puts all of this in the Audit Trail of its audit justification document. A Decision Policy Matrix checklist, and appeals process information if it applies to a DENY decision, go in the closing part, titled Regulatory Compliance.